**Give me the short decision tree for a leak on a Claude Enterprise MCP tunnel showing "Use connect tokens for this tunnel".**

That banner, or a **Beta token** on the page, marks a research preview tunnel with three cases. Follow each one that applies.

- **Beta token:** It has no **Revoke**. An Owner rotates it, which disconnects the tunnel clients that use it, and contacts your Anthropic account team.
- **Tunnels API key, cluster, host or Owner's account:** An Owner first revokes each active key (**Tunnels** page, **Manage keys** under **Tunnels API**). The compromise procedure or the exposed-key steps come next, in that order if both apply.
- **Anything else:** Use the compromise procedure if one of its cases applies, otherwise the leaked-token steps.

On a release before 3.0.0, ask the account team for any tunnel check, revoking no certificate until then.